Crop tools have a simple job when given to Claude Fable 5.1: for a chosen region of an image, the tool hands that region back cropped and enlarged. The enlarged view lets the model examine specific details in more depth, which helps on complex visual inputs such as dense charts. A working definition of such a tool is available in the crop tool recipe at https://platform.claude.com/cookbook/multimodal-crop-tool.